**Configuring Claude Platform SDK tracing: code, environment, or both**

*With OpenTelemetry tracing in the Claude SDK, is everything set in code? Our deploys are driven by env vars and I'd hoped to use some.*

Environment variables exist for it. OpenTelemetry SDK tracing on Claude Platform has SDK options and also environment variables. Setup involves two other pieces: you run the install command for your programming language, since that command is language-specific, and you set up a tracer provider. The SDK tracing page at `https://platform.claude.com/docs/en/manage-claude/opentelemetry/sdk.md` gives the install commands, the tracer provider setup, and the exact option and variable names, so copy the names from there into your deploy configuration.